**Model-not-found failover and a new AWS upstream in the Claude Code gateway**

When a model-not-found response comes back to the gateway, the failover chain advances, a behavior that began with Claude Code 2.1.198. That version also widened the set of upstream providers the gateway can use. The provider it added was Claude Platform on AWS, which goes by the identifier `anthropicAws`.